**Pre-launch checklist for a service that uses the tool search tool**

The tool search tool lets Claude 4.5 and later models discover tool definitions during a request. Tools marked `defer_loading: true` are called deferred tools, and they load only when a search finds them. Work through these checks before release.

1. **Confirm the platform.** Tool search is stable on the Claude API, Amazon Bedrock, Claude Platform on AWS, Microsoft Foundry, and Claude Models on Google Cloud (Anthropic managed or Google managed).

2. **Check the API path on Amazon Bedrock.** A service on bedrock-runtime has to call the InvokeModel API, since the Converse API does not offer this tool.

3. **Record the variant in use.** The `type` string determines the style of search:

   | Variant | `type` | What Claude writes |
   |---|---|---|
   | Regex | `tool_search_tool_regex_20251119` | Regex patterns |
   | BM25 | `tool_search_tool_bm25_20251119` | Natural language queries |

4. **Describe the data handling accurately.** Anthropic runs the search server-side. Each call searches the request's tool definitions in memory, and nothing is stored once the response is returned. The feature is eligible for zero data retention (ZDR), but restrictions apply to Covered Models.

5. **Test the tool loop with a deferred tool.** Anthropic runs the search, while the application runs the tools that the search finds. For example, send `claude-opus-5-6` a weather question with a deferred `get_weather` tool. Once the model discovers and calls it, the response finishes with `stop_reason: "tool_use"`. Verify that the service executes `get_weather` and replies with a `tool_result`, the same handling that any normal tool call gets.